**`aws configure` for Claude Code on Amazon Bedrock**

`aws configure` is an AWS CLI command that stores an IAM user's access key where Claude Code can find it when it runs on Amazon Bedrock. It prompts for three values: the access key ID, the secret access key and a default region.

```bash
aws configure
```

The key is written to the `default` profile in `~/.aws/credentials`. Claude Code relies on the default AWS SDK credential chain, and that chain reads the file. AWS warns against using an IAM user's access keys when you develop purpose-built software or work with real data.